`joinSession()`, `closeSession()`, `leaveSession()` and `destroy()` are the core methods of the Zoom Video SDK UI Toolkit, as listed by the ui-toolkit skill of the partner-built Zoom plugin. `joinSession()` starts a video session. `closeSession()` ends the session and removes the UI. `leaveSession()` leaves without destroying the UI. `destroy()` cleans up the UI Toolkit instance. The first two take the container element in which the toolkit renders:

```javascript
uitoolkit.joinSession(container, config);
uitoolkit.closeSession(container);
```